Message 3 of the four-message cold outreach sequence gets special attention in the outreach-composer skill, part of Anthropic's Small Business plugin. The skill calls it the message most owners skip and the one that most often works. Its content is something the prospect can use whether or not they ever buy, such as a relevant code change, a seasonal warning, or a benchmark. According to the skill, it gets read precisely because it is the only message in the sequence that isn't asking for something.